**We call Claude on Amazon Bedrock through Boto3 only. Does the Anthropic SDK's new `2026-10-21` default change our requests?**

No. When Boto3 calls `InvokeModel`, you write `anthropic_version` into the request body yourself, so the Anthropic SDK's default never applies. Create a `bedrock-runtime` client, serialize the body as JSON, and pass the model separately through `modelId`:

```python
import boto3
import json

bedrock = boto3.client(service_name="bedrock-runtime")
body = json.dumps(
    {
        "max_tokens": 256,
        "messages": [{"role": "user", "content": "Hello, world"}],
        "anthropic_version": "bedrock-2023-05-31",
    }
)

response = bedrock.invoke_model(
    body=body, modelId="global.anthropic.claude-opus-5-6"
)

response_body = json.loads(response.get("body").read())
print(response_body.get("content"))
```

After `json.loads` parses the response body, the `content` field holds Claude's output. Claude Opus 5.6, used above, is a Covered Model, a category with a data retention requirement that you need to meet before calling it.